**Q: So my SKILL.md is written and I've dropped in my scripts and reference docs. Am I done, or is there more I'm supposed to do before calling it finished?**

Three steps remain, according to the eight-step workflow in the skill-development skill from the plugin-dev plugin for Claude Code. Step 6 is to validate: check the description, the writing style and the organization of the skill. Step 7 is to test, which means verifying that the skill loads on the expected triggers, the user requests it was designed to respond to. Step 8 is to iterate, improving the skill based on how it gets used. Validation is not optional in this guidance, since skill-development also lists skipping validation among the things not to do.